**What does the "Explain X" button at the bottom of the tres-tx-story widget do?**

It sends a follow-up question about the contract or protocol in the transaction. The button belongs to the footer route card that the tres-tx-story skill, from the TRES Finance plugin for Claude Code, places in its transaction widget. The card shows a yellow badge with the function name, then "via ContractName", then protocol tags, then the "Explain X ↗" button:

```
[function() badge]  via ContractName  · [protocol tag] [protocol tag]  [Explain X ↗ button]
```

Clicking the button makes this call, with the bracketed part standing for the contract or protocol name:

```
sendPrompt('How does [ContractName/protocol] work?')
```